Strict rules on cross-border transfers, data localization requirements and CAC oversight mark out China's privacy law, PIPL, in the view of the compliance-check skill from Anthropic's legal plugin. A notifiable data breaches scheme and a set of principles known as the APPs, short for Australian Privacy Principles, are what the skill records for Australia's law, the Privacy Act. The skill assists legal workflows without providing legal advice, and it calls for review by qualified legal professionals.